**Q: I'm drafting my first SEP for the Model Context Protocol, and honestly it goes against one of the design principles a little. Should I just leave that unmentioned and hope nobody notices?**

Mention it. MCP Core Maintainers cite the design principles when they accept or reject Specification Enhancement Proposals (SEPs), so those principles are part of how your draft will be judged. A proposal that cuts against a principle should say so and argue why.

Suppose your SEP adds a second way to solve a problem that MCP already handles. That runs against "convergence over choice," which calls for one way to solve a problem. Name that principle in the proposal and make the case for why the addition is still justified.